`"auto"` is the default value of `service_tier` on the Claude Messages API; the only other accepted value is `"standard_only"`. Under `"auto"`, a request uses Priority Tier capacity (legacy committed capacity, held only by organizations with an existing commitment) if it is available and falls back to the organization's other capacity if not. This Python SDK request spells out the default:

```python
client = anthropic.Anthropic()

message = client.messages.create(
    model="claude-opus-4-8",
    max_tokens=1024,
    messages=[{"role": "user", "content": "Hello, Claude!"}],
    service_tier="auto",
)
```